**Thinking blocks in turns carried into a restarted thread**

*Q: A summary loses the exact wording of the code review comments we were discussing. If I paste the last couple of exchanges into the new Claude message thread, can I include them as they are, thinking and all?*

You can carry those exchanges over word for word, with one edit. After threshold compaction (beta, `compact_20260112`), the new thread's create request starts with the `assistant` message that holds only the `compaction` block. Your recent turns follow it, and the last message must be a `user` message.

The edit concerns thinking: on models with preserved thinking, remove the `thinking` and `redacted_thinking` blocks from the turns you add. Ending on an `assistant` message that contains anything besides the block is risky, since the API might serve the request without storing it, and the next continue request then returns a 404 error.